"Quick Probes" is a list of four checks for a Zoom Video SDK app in the Video SDK runbook of the partner-built Zoom plugin, in Anthropic's `knowledge-work-plugins` repository. The app's signature endpoint should return a valid JWT (JSON Web Token) payload. Join should succeed for two users on the same `topic`. The audio/video start calls should return success. Browser logs should show no mixed-content blocking and no CORS (cross-origin resource sharing) blocking.